Trimming a container down to the minimum, a developer of a library-catalog cleanup agent removed every package that her own code never calls. She kept the standard `grep` binary and assumed that text search for the agent was covered.

It isn't. The `grep` tool of a self-hosted Claude Managed Agents worker, the process that runs the agent's tools, searches with ripgrep, so ripgrep has to be in the image. A custom sandbox image needs these packages:

- Git 2.38 or later
- `curl`
- `jq`
- ripgrep

Git carries a minimum version, so she checks what her base image installs with `git --version` instead of only confirming that Git is present. If the image runs on Kubernetes, it needs one more package: an `nc` that supports `-z`, `-w`, and IPv6.